Availability of the Claude Code Analytics API is tied to the platform. The API, which returns daily aggregated Claude Code metrics from `/v1/organizations/usage_report/claude_code`, is offered on the Claude API. For an organization using Claude Platform on AWS, the place to look is different: its Claude Code usage is viewed on the **Usage** page in the Claude Console instead.